**Half our tools are described in Title Case and half in lowercase. Will capitalization break Claude's regex tool search? And which regex flavor is it, JavaScript or PCRE?**

Capitalization is no problem, because matching with `tool_search_tool_regex_20251119` is case-insensitive. A pattern of `weather` finds a description that says "Weather" just as well.

The flavor is Python. With this variant of the Claude API's tool search tool, available on Claude 4.5 and later models, Claude writes patterns for Python's `re.search()` and does not send natural language queries. Claude composes the pattern itself, so you don't supply it. A pattern can be at most 200 characters long. If you want plain-language searches, declare the other variant, `tool_search_tool_bm25_20251119`.